If a task depends on files, tools, or MCP servers that live on your computer, and you still want to direct it from a phone, the Claude Code feature to use is Remote Control. With it, the Claude mobile app (iOS or Android) acts as the controller for a session on your machine, and that machine continues to run the code and access the filesystem. You need a claude.ai account, and the computer has to stay on with Claude Code or the Desktop app open.